`prompts/canopy/BUILD_PLAN.md` is a project specification in Anthropic's GitHub repository `anthropics/riv2025-long-horizon-coding-agent-demo`. It instructs the demo's autonomous coding agent to build Canopy, a sample JIRA-like project management application. The agent system in that repository builds full-stack applications from GitHub issues, using AWS Bedrock AgentCore and the Claude Agent SDK. Anthropic built the repository for the AWS re:Invent 2025 demo; it is now archived and is no longer maintained.